**Q: I thought Claude Code could only be hooked to one MCP server at a time. We use Sentry, Jira, Slack and some in-house tooling, so do I have to pick?**

You don't have to pick. Claude Code can combine multiple MCP (Model Context Protocol) servers into a custom workflow that matches your development needs. For your stack, you might set up:

- A Sentry server to fetch production error details
- A Jira server to read ticket requirements
- A Slack server to notify your team when work is complete
- Custom servers for your own tools and processes

Servers are added with `claude mcp add`, which takes a server name and a start command. Stop any running Claude Code session before adding them, and restart Claude Code afterward to connect.